To prove its identity to the Zoom REST API, each request in the Zoom plugin's meeting lifecycle examples passes an access token as a bearer credential. When the request also sends JSON, as creating or updating a meeting does, it declares the body's format too. The plugin's Node.js helpers write both into the `fetch` options:

```javascript
headers: {
  'Authorization': `Bearer ${accessToken}`,
  'Content-Type': 'application/json'
}
```

The curl versions spell the same two headers as `Authorization: Bearer ACCESS_TOKEN` and `Content-Type: application/json`.